A volunteer who runs a community radio archive has a folder of old recordings that her editing software will not open, plus a few scanned flyers in an awkward image type. She already works in Claude and wonders whether something in its marketplace handles file conversion.

Convertfile is the plugin that fits. It is listed in the Claude marketplace, and its stated purpose is to convert a picture, a sound or a text file. Her recordings count as sounds and her flyers as pictures, so both fall within its scope. The plugin also explains how any conversion goes in the Convertfile app, which helps when she wants to understand a step before taking it.

The listing gives its maker as "system operator". To install it, she opens the Convertfile page in the marketplace and selects "Add to Claude", a link that opens in a new tab.